Narrowing down a self-hosted environment's sessions or runners by their status became possible on October 9, 2026, with more than one status selectable together. An admin does this in admin settings by opening the environment's Activity tab and using the status filter on the Sessions or Runners list, a cloud sessions addition in Claude Code 2.1.296.